Anthropic's Zero Trust for AI agents guide gives a rule for automated incident response: "automate the bookkeeping around incidents, not the decisions." Under this rule, models should take notes, capture artifacts, pursue parallel investigation tracks and draft the postmortem. Three kinds of decision are left to people, since the guide says humans should make the containment calls, the disclosure calls and the customer-comms calls.